`refresh.status: "no_refresh_token"` appears in a sample failed `vault_credential_validation`, the object that `mcp_oauth_validate` returns for an OAuth vault credential in Claude Managed Agents (beta). In that sample it is paired with `has_refresh_token: false` and a top-level `status` of `"invalid"`. The `mcp_probe` field names the MCP handshake step that failed, `initialize`, and records the 401 response. The relevant fields look like this:

```json
{
  "has_refresh_token": false,
  "status": "invalid",
  "mcp_probe": {
    "method": "initialize",
    "http_response": {
      "status_code": 401,
      "content_type": "application/json",
      "body": "{\"error\":\"invalid_token\"}",
      "body_truncated": false
    }
  },
  "refresh": {
    "status": "no_refresh_token",
    "http_response": null
  }
}
```